**I heard the builder style is the preferred way to create objects in Anthropic's PHP library. Still true?**

The recommendation runs the other way. For value objects in the Anthropic PHP SDK (small typed objects such as `Base64ImageSource`), the recommended approach is the static `with` constructor with named parameters: `Base64ImageSource::with(data: 'U3RhaW5sZXNzIHJvY2tz', ...)`, where `...` stands for the remaining arguments.

Builders are provided too. In that form you instantiate the class and then call a method for the field:

```php
(new Base64ImageSource())->withData('U3RhaW5sZXNzIHJvY2tz')
```

Existing builder code uses a form that the SDK offers, and `with` plus named parameters is the recommended one for what you write next.